**Q: We run a support chat on the Claude API where a customer sits waiting on every reply, and sessions get long enough to need summarizing. Threshold compaction or on-demand?**

Choose on-demand compaction, sent in the background. Both options condense earlier turns into a summary, and both are in beta, but they differ in who waits. At a token threshold (`compact-2026-01-12`), the request that crosses the limit writes the summary before answering, which adds that time to your customer's turn. On demand (`compact-2026-09-04`), a separate request returns the summary, and when it runs in the background no turn waits for it. One condition applies: turns sent while the summary is being written still carry the full history, so request the summary early enough that those turns fit in the context window.